**Q: I'm new to Anthropic's small-business plugin. I assume that if I say "log this call" without naming the meeting, crm-autopilot just grabs my last one and logs it without asking me anything?**

The fallback part is close, but it does ask. In the crm-autopilot skill's log-call example, a request that names no specific event falls back to the most recent completed meeting in the last 24 hours. Since that choice is inferred context, the example has Claude confirm the meeting with the user before proceeding. With the example's sample meeting, the check reads:

> "Logging the 'Acme — technical deep dive' call from 10:00am this morning — correct?"

Only after the user confirms does the skill read the event details and move on to looking up the attendees in HubSpot.